**One Zoom Cobrowse session, step by step**

This timeline follows an illustrative session through the methods and events of the Zoom Cobrowse SDK, as documented in the API reference of the partner-built Zoom plugin in Anthropic's knowledge-work-plugins repository. Throughout, `cobrowse` is the initialized SDK instance.

**1. The session begins.** The application awaits `startSession()`, which returns a PIN and a session ID, both strings.

```javascript
const session = await cobrowse.startSession();
// Returns: { pin: string, sessionId: string }
```

The `sessionStarted` event delivers a session object as well. Its `session.pin` is the PIN for the agent to join, and its `session.sessionId` is the unique session ID.

**2. An agent arrives.** A handler for `agentJoined` receives an agent object with two documented fields: `agent.name`, the display name, and `agent.userId`, the user ID.

**3. Sharing is interrupted and restored.** Screen sharing stops with `pause()` and continues with `resume()`. Neither call is written with `await` in the reference.

```javascript
cobrowse.pause();
cobrowse.resume();
```

**4. The agent disconnects.** This is reported by `agentLeft`, whose callback also takes an agent object.

**5. The session closes.** The application ends the current session with an awaited call:

```javascript
await cobrowse.endSession();
```

Termination of a session is signaled by the `sessionEnded` event. Its callback has an empty parameter list, so no session or agent object is handed over:

```javascript
cobrowse.on('sessionEnded', () => {
  // Session terminated
});
```